**Could someone critique my placeholder text? For an async render call I send `"content": "Done: request accepted"` with `"status": "running"`.**

It has two problems. With async tools on the Claude API (on models that support them), that block is the call's first running result, and wording that sounds like a final outcome can lead Claude to treat the call as finished. "Done" carries that risk. It also fails to identify the work. Something like this fits better:

```json
{
  "type": "tool_result",
  "tool_use_id": "toolu_01",
  "content": "Started job 47. The render is still running.",
  "status": "running"
}
```

It is short, states that work continues, and names the job. Claude needs that ID if another of your tools accepts one, such as a tool that cancels work. Keep text from sources outside your control out of this first result as well.